**Q: Before I try the EDEN connector in Claude, I'd like to know what's under the hood. What data did Basecamp Research train the model on, and how big is it?**

EDEN was trained on a dataset called BaseData. Basecamp Research describes EDEN as its frontier biological foundation model and calls BaseData the world's largest biological dataset. By the company's figures, BaseData holds over 10 billion novel genes from more than a million species. The material was collected across 200+ sampling expeditions in 30+ countries. These numbers, and the "world's largest" description, are Basecamp Research's own claims, made in the Claude marketplace listing for the EDEN by Basecamp Research connector, which is for research use only.